A supervising attorney with ten minutes before a meeting wants to know what the write-up of a proposed handbook edit will contain. The handbook-updates skill in Anthropic's employment-legal plugin fixes the format. Under the title `## Handbook Update: [Section name]` come the change diff, two tables, a promise check and a ready-to-publish checklist. The table headers are:

```markdown
| Section | References changed section | Still accurate? | Fix needed |
| State | Current supplement | After change | Action |
```

The first table covers cross-reference impact: each handbook section, how it refers to the changed one, whether it is still accurate (✅ or ⚠️) and what to fix. The second covers state supplements. Status after the change is still valid, obsolete or needs update, and the action is none, update or new supplement needed.